Running a breadth pass takes two moves inside an eval hill-climb on a Claude-powered app. Minimal coverage is drafted for every uncovered dimension, with the drafts written in parallel. All the drafts are then applied together, in the same round. The hill-climbing loop normally allows one change per round, and the breadth pass breaks that rule on purpose. It suits a long tail: a dozen dimensions with at most 2 failures each and no coverage in the artifact being tuned.